**When a Claude Tag setting is inherited, does the response identify the exact workspace, or only say "workspace"?**

It gives the ID. In a channel's `sources` object from the Claude Tag API (beta, Claude Enterprise only), a `slack_workspace` source names its workspace in `slack_workspace_id`, and a `slack_channel` source names its channel in `slack_channel_id`:

```json
{
  "enabled": {
    "type": "slack_workspace",
    "slack_workspace_id": "slws_011CZkZnWa7xPc3uJfZe5LgT"
  },
  "instructions": [{ "type": "slack_default" }],
  "model": {
    "type": "slack_channel",
    "slack_channel_id": "slch_011CZkZmRt4vNq8sHbYw2KdX"
  }
}
```

The `instructions` entry has a different shape. It is a list of sources, because Claude Tag joins the instruction text from every level. In this example the list has one item, `slack_default`, which points to the organization-wide values set in claude.ai.